A physiotherapist preparing a talk for colleagues wants studies on exercise after knee surgery. He also expects someone in the audience to ask how he found them, and he wants a precise answer to give.

With the OpenAlex plugin added to Claude, the literature-search skill fits his request. It finds scholarly papers on a topic using OpenAlex, which the plugin's listing describes as the free and open index of the world's scholarly research. The papers are reported together with the exact query behind them, so he has the search itself to show alongside the results. The skill is intended for cases such as a user asking for papers, studies, evidence or prior work on a topic, or for a reading list. He can simply ask Claude for studies on his subject.